**Why newer files remain after a failed restore in Claude Code**

After an attempt to return to a checkpoint (an earlier point in the session), you may still find files that Claude wrote later than that point. Claude Code retains them when a restore has failed, and removing the unwanted ones is then a manual job for you. The notice that tells you this happened, and how many files stayed, is `Kept N files created since then, because a restore failed`.